# Decision guide: commercial terms, ZDR or in-tenancy for legal work with Claude

A legal team choosing how to deploy Claude can take the choice in two stages: the baseline first, then any option that a sensitive matter might call for.

**Stage one: is the baseline in place?** For legal technology, Anthropic regards commercial terms as the baseline expectation. They include a DPA (the data-processing terms) and the no-training commitment, under which content from Team and Enterprise plans, the Claude Platform and the API is not used for model training by default. Check this before comparing further options.

**Stage two: does the matter need more?** Anthropic suggests considering whether a matter's sensitivity calls for one of these:

| Option | Who can use it | Limits |
|---|---|---|
| Zero Data Retention (ZDR) | API customers, as an alternative to standard 30-day retention | Eligible endpoints and models only |
| In-tenancy deployment | Organizations whose policy is that data stay in their own cloud environment, via AWS Bedrock or Google Cloud Vertex AI | Alters data location and the contracting party; does not by itself turn off safety monitoring |

Safety monitoring here means the processing of retained data by automated safety systems for potential harm, where only flagged content can reach a human reviewer.

**Who decides whether the setup is enough?** Anthropic believes that lawyers can configure Claude's commercial offerings so that privilege and confidentiality are maintained. That belief is Anthropic's view and not legal advice. Whether one particular configuration satisfies your confidentiality, privilege or regulatory obligations is a question to put to your own counsel.